An operations administrator at a media company pinned each client to one machine so that its Model Context Protocol (MCP) calls always reach the same backend. It works, but one machine is now overloaded while others sit idle, and growing the fleet is awkward.

His workaround has a name: sticky sessions, which bind a client to a specific server. SEP-2575, "Make MCP Stateless", created on 2025-06-18, lists it among the complex and fragile solutions that stateful MCP forces on operators. The SEP names the costs he is seeing: more complicated infrastructure, possibly uneven load distribution, and non-trivial horizontal scaling. Its proposed fix lay in the protocol itself, making MCP stateless by default with no state-establishing handshake. The SEP is Final and historical, so his migration plan should follow the current MCP specification and changelog.